**Nothing to select on the approval page**

Picture a person whose single Claude organization owns the live app they are trying to link. In the Claude Platform OAuth linked billing beta, their approval page offers nothing to choose. The same happens to someone lacking the Admin or Billing role everywhere, someone whose organizations are all of a kind that can't link, and someone unable to approve for the organization already linked to the sent user profile. Clicking the button back to the app yields `access_denied`, just as **Cancel** does, though the last case might yield `user_profile_already_linked`.